# Reverse glossary: from a Claude API error type to its status and fix

Logs often record the error `type` string from a Claude API response and drop the HTTP status. This glossary starts from the type.

| Error type | Listed HTTP status |
| --- | --- |
| `api_error` | 500 |
| `authentication_error` | 401 |
| `billing_error` | 402 |
| `conflict_error` | 409 |
| `invalid_request_error` | 400 |
| `not_found_error` | 404 |
| `overloaded_error` | 529 |
| `permission_error` | 403 |
| `rate_limit_error` | 429 |
| `request_too_large` | 413 |
| `timeout_error` | 504 |

Two rows cannot be read backward with certainty. The API might attach `invalid_request_error` to other 4XX statuses that are absent from the table, and it sends `timeout_error` with statuses besides 504.

**`timeout_error`.** With a 504, time ran out while the request was being processed. A 500 can carry the same type, for example when a request reaches the server's time limit before the response has started. Messages API requests that run long belong on the streaming Messages API.

**`not_found_error`.** The requested resource wasn't found. Inspect two parts of the request URL: the endpoint path and each resource ID in it.

**`request_too_large`.** The request holds more bytes than the API accepts. The maximum is set per endpoint, so compare the size with the limit of the endpoint that you called. On the first-party Claude API, the Messages API accepts up to 128 MB and the Files API up to 500 MB.

**`conflict_error`.** The request clashes with the resource's current state. The resource may have been modified concurrently, or a value that has to be unique may already be taken. Clear up the conflict first and send the request again afterward.